*From a first-time Skill author:* My Agent Skill got bounced in review over a token I left in a helper script. It won't run without one, so what am I supposed to do?

**Answer:** Take the token out of the Skill and supply it through an environment variable or a secure credential store. API keys, tokens, and passwords should never appear in Skill content, which covers scripts as well as `SKILL.md` and other files.

Your reviewer was following a standard step: enterprise reviewers check Skill files for hardcoded credentials before deployment. The finding is High concern because a secret written into a Skill is exposed in Git history and in the context window.